Removing an attachment from an Astravue workspace through Claude maps to `astravue_delete_attachment`, and removing a checklist item maps to `astravue_delete_checklist_item`. A custom field and a custom field option have separate tools, `astravue_delete_custom_field` and `astravue_delete_custom_field_option`, while a filter is removed with `astravue_delete_filter`. These are among the deletion tools of the Astravue App in the Claude marketplace.